**We're a small shop and haven't set up groups in our identity provider. Can self-hosted Claude Managed Agents just give every signed-in person the same role?**

Yes, through `default_role`. Each `auth.issuers` entry must set `roles` (group-to-role pairs), `default_role`, or both, so an entry with only `default_role` is valid. That field is the role given to a caller whose groups match no `roles` entry. The roles are `admin`, `developer`, and `user`.

```yaml
audiences: [cma-team]
default_role: developer
```

Before you set it, work out who can obtain a token for that audience from your provider. Use `default_role` only if every one of those people should have access. If some of them shouldn't, create groups, list them under `roles`, and leave `default_role` unset.